**Q: Why would it matter which shell command puts renewed cert files in place on a Docker Compose install of a Claude Enterprise MCP tunnel? A file is a file.**

The proxy doesn't see a file that `mv` or `install` replaced, so the command does matter. Copy the new files over the old ones with `cp`, from the install's deployment directory:

```bash
sudo cp /path/to/tls.key data/tls.key && sudo cp /path/to/tls.crt data/tls.crt
```

Replace `/path/to` with the directory that holds the new files.

If you already used `mv` or `install`, read the `mcp-proxy` log. When it shows neither `TLS certificate reloaded` nor a failure, create both containers again. They start with the new files.